**I'm eager to start. Can't I just paste my project into an AI and figure out the ground rules as I go?**

AI Fluency for Scientists (beta), a Claude Academy course for life scientists, advises doing it in the opposite order. Before you give an AI your work, make two decisions. First, develop a plan for how you will collaborate with it. Second, decide what data you feel comfortable sharing with it. The course puts this in its opening part, "Lay the groundwork", which is meant to leave you with an understanding of different approaches for collaborating with AI and with your own rules for what you want to share. Handing over the project comes after those rules exist.